**`limit` and `page` on Claude Tag's List Slack Workspaces**

`limit` and `page` are the pagination parameters of `GET /v1/organizations/claude_tag/slack_workspaces`, a beta Claude API endpoint for Claude Tag. `limit` sets the number of items per page, from 1 to 100, and defaults to 20. `page` takes an opaque cursor copied from an earlier response's `next_page` field, which is null on the last page. A cursor only resumes a request that uses the same `include_inherited` value, the flag that chooses between applied and stored settings.

```
GET /v1/organizations/claude_tag/slack_workspaces?limit=100
```